Before continuing a broken Claude Messages API stream from its saved text, a recovery handler should ask one question about the original request. For most streams, the received content is kept and the model is asked for the rest. For some, the received content must be thrown out and the whole request submitted a second time. The streams that call for this restart are those using structured outputs or strict tools.